**Q: How do I tell whether org policy is what's blocking my skill's hooks in Claude Code?**

Type `/status` in a Claude Code session and read the `Setting sources` line. If it includes `Enterprise managed settings`, managed settings apply to you, and a plugin-only lock is a possible cause.

That line doesn't confirm the lock by itself, so the next step is a question for your administrator: does `strictPluginOnlyCustomization` lock hooks? That managed setting lets an administrator restrict hooks to plugins and managed settings. Under it, a skill keeps its frontmatter hooks only if it's a plugin skill, a bundled skill, or a skill in the managed settings directory, and the hooks in your own settings files don't run either.